Claude Code Setup operates in read-only mode. The plugin, which is listed in the Claude marketplace on claude.com, analyzes a codebase and recommends Claude Code automations such as hooks, skills, MCP servers and subagents, but it does not modify the user's files. Its output is a set of recommendations based on what it finds in the project.